**`kubectl get crd` and `helm get manifest` as `v1alpha1` checks**

`kubectl get crd` and `helm get manifest` together show whether self-hosted Claude Managed Agents on Google Kubernetes Engine (GKE) still depends on the Agent Sandbox `v1alpha1` API. The first prints the versions that the cluster stores for a custom resource definition:

```bash
kubectl get crd sandboxes.agents.x-k8s.io -o jsonpath='{.status.storedVersions}'
```

Repeat it for `sandboxclaims`, `sandboxtemplates` and `sandboxwarmpools`, adding `.extensions.agents.x-k8s.io` to each name. The second covers an environment's install of the sandbox chart. Run `helm get manifest cma --namespace cma`, substituting that environment's own Helm release and namespace, and read the API version of the `SandboxTemplate` object.